The typed result class in a camping-site availability checker declares `content` as a string. It was fine for stubs, but now the developer needs to tell Claude which tab just loaded.

For Claude's browser use tool (`browser_toolset_20260801`), a `tool_result` may carry `content` as either a plain string or a list of content blocks. A short string such as `typed: lakeside` is enough for a `type` call. For navigation and tab-management members, a real executor (the application code that drives the browser) adds a `browser_state` block describing the tabs, and that takes the list form. The `content` of a `navigate` result looks like this:

```json
[
  { "type": "text", "text": "Navigated to https://example.com/campsites" },
  {
    "type": "browser_state",
    "tabs": [
      {
        "tab_id": "tab-1",
        "title": "Campsites",
        "url": "https://example.com/campsites",
        "active": true
      }
    ]
  }
]
```

The class should accept both shapes.